**One of our Anthropic orgs is applying for a program, and a different one creates our user profiles. The same AWS account matters for both. Where do I link it from?**

Ask your Anthropic account team which organization to use. That's the rule when you're linking for both purposes and they belong to two organizations. With a single purpose, the choice in the Verification Portal is simpler. A link made for a program comes from the organization that has the program or is applying for it. A link made to send user profile IDs comes from the organization that creates your user profiles. Wait for the answer before linking, because you can't move the account to another organization yourself.